**Which page do I look at when approving the grading in `build-eval`?**

Use `report.html`, the report produced by the hillclimb report builder. That file is the deliverable of the tooling, and the `build-eval` grading sign-off takes place on it. This holds even when other HTML pages exist for the same flow. A chart, a diff view or a dashboard that someone wrote by hand is a supplement: it gets its own file name, never `report.html`, and it links back to `report.html` for whatever it doesn't cover. If a custom page is sitting next to the builder's output and you are unsure which one counts for approving the grades, it is the builder's `report.html`.